Because SWE-bench Pro is public, a developer may wonder whether memorized tasks skew Anthropic's comparisons of Claude models on it. Anthropic removed the problems where a model judge saw strong signs of training recall and counted again. No comparison reversed and no tie broke; score gaps shifted by under 2 points, and cost ratios by at most 11% of their value. The problems left in might also have appeared in training, so this recall recount does not exclude a recall effect.